**Reducing Manual mode prompts for read-only calls**

Working in Claude Code's Manual permission mode lets you see edits and commands before they happen, but it can mean approving the same read-only calls over and over. An allowlist in `.claude/settings.json` covering your common read-only Bash and MCP calls reduces those interruptions, and you don't have to compile it yourself. Claude Code can build it by going through your recent transcripts when you run `/fewer-permission-prompts` in a session.